**The RAG pipeline with Claude: seven steps**

A RAG (retrieval-augmented generation) pipeline with Claude finds the parts of a document that relate to a question and hands them to Claude. It runs in seven steps:

1. Chunk the source documents.
2. Generate an embedding (a list of numbers) for each chunk.
3. Store the embeddings in a vector database.
4. Embed the user's query when a question arrives.
5. Find the most similar stored embeddings using cosine similarity.
6. Add the relevant chunks to a prompt along with the question.
7. Send the enhanced prompt to Claude for a response.